Ingrid administers cloud infrastructure for a company whose document analysis product reaches Claude through AWS, and a second team is evaluating Google Cloud. She has been asked whether requests can still be attributed to individual customers when they go through a cloud provider.

They can. User profiles, the opaque identifiers a platform assigns to each end customer and sends with every request for them, work on AWS, Google Cloud and Microsoft Foundry. Setup and support differ by platform and by model, though, so Ingrid can't assume that the AWS steps carry over to Google Cloud. In some cases, the cloud account has to be linked to the company's Claude organization. Before creating the first profile, she should read Anthropic's guide "Use user profiles on a cloud platform."